An organization that has not been verified can consider 15 of the 18 current recommended Claude models: every Fable, Opus, Sonnet and Haiku entry has plain Active status. The remaining three are reserved for verified organizations, and all of them belong to Claude Mythos. Before a developer writes `claude-mythos-5`, `claude-mythos-5-1` or `claude-mythos-5-2` into Claude API code, the organization's verification needs to be in place.